The book-of-record question in the alts-brief skill of Anthropic's Claude for Financial Advisors plugin asks the advisor which platform holds a household's liquid book and IPS target, when tools exist for more than one. Claude is told to ask it when the alts reads return, whether with a match, `NOTHING FOUND` or a failure, and before any Step 2 (liquid) read goes out. If no alts read identified the household, Claude asks with the name as the advisor gave it instead of reading a liquid platform to find it. Guessing and merging two platforms' liquid figures are forbidden.